A company's in-house litigation counsel may receive a demand letter, be served with a subpoena, face a regulator inquiry, get a preservation demand, or find the company targeted by a cease-and-desist letter. All of these arrive from the outside world and need to be triaged and possibly answered. In Anthropic's Litigation Counsel Plugin (the litigation-legal directory of the anthropics/claude-for-legal repository on GitHub), the triage and response work for such items is kept in the folder named `inbound/`.